**Test plan: a hand-written Claude tool loop in Python**

*System under test.* A calendar agent calls `client.messages.create()` with `model="claude-opus-5-6"`, runs whichever tools Claude requests through `tool_use` blocks, and returns `tool_result` blocks. The tests feed it stubbed Claude API responses and inspect the requests it builds.

**Case 1: opening request.** Assert that a `tools` array travels with the user message. Every entry must have `name`, `description` and `input_schema`, the JSON Schema object that tells Claude which arguments to pass.

**Case 2: loop condition.** Stub two consecutive responses with `stop_reason` equal to `"tool_use"`, the value meaning Claude has determined that a tool call is needed, then one with a different value. Expect tools to run after each of the first two and the loop to exit on the third.

**Case 3: history after one pass.** Stub a response with two `tool_use` blocks. Before the following API call, `messages` must have grown by these two entries, in this order, with two items in `tool_results`:

```python
{"role": "assistant", "content": response.content}
{"role": "user", "content": tool_results}
```

**Case 4: failing tool.** Make the tool raise `ValueError("Too many attendees (max 10)")`. No exception may escape the loop, because the tool execution sits inside `try`/`except`. The result recorded for that `block`, with `exc` as the caught exception, must be:

```python
{"type": "tool_result", "tool_use_id": block.id, "content": str(exc), "is_error": True}
```

Assert also that the agent sends another request afterward, so the error text reaches Claude.